**Q: Total beginner here! The descriptions I've seen list skills, agents, hooks and MCP servers. Do I really need to build all four before I have a working Claude Code plugin?**

You don't. Those four are examples of components, the pieces a plugin can carry, and a Claude Code plugin may hold any mix of them. No particular component is required.

A plugin whose only component is a single greeting skill loads and runs fine, and one skill is the smallest example that shows the directory layout. You could equally ship only agents, only hooks, or a skill alongside an MCP server. Add just the directories for the components you use.